**Q: If a manager writes something like "delete this" in a message, will the employment-legal investigation skill pick it up? I'd hope so.**

Yes. Admissions are one of the pull criteria, the tests for surfacing a document, in the internal-investigation skill of Anthropic's claude-for-legal employment-legal plugin. The skill tells Claude to surface any document that contains an explicit or implicit admission, and it gives four example phrases: "I shouldn't have," "I know how this looks," "don't put this in writing," and "delete this." Because a document needs to meet only one criterion, an admission alone is enough. The document is then added to the investigation log as an entry, and the entry records which criterion triggered it.